**"Available" and "Eligible": two status words for the Claude Messages API**

Anthropic describes the standing of the Messages API, its interface for sending prompts directly to Claude models, with two different words. They answer different questions.

"Available" concerns support. It is the status that the Messages API holds on each platform that offers it, and in every case it extends to all models. No individual model is carved out, and no supported platform has a narrower entry than the others.

"Eligible" concerns data handling, where two arrangements are listed.

The first is zero data retention, abbreviated ZDR. The Messages API is eligible for it, and the eligibility describes standard API calls for generating Claude responses. A qualifier belongs to this status: restrictions apply to the models classed as Covered Models. A statement about ZDR that drops the qualifier is incomplete.

The second is HIPAA. The Messages API is eligible for HIPAA readiness, and this entry reads simply "Eligible", with no further details beside it.

Both data handling statuses name a single applicable endpoint, `/v1/messages`.

| Question | Status | Scope or qualifier |
| --- | --- | --- |
| Is the Messages API supported? | Available | All models, on each supported platform |
| Zero data retention? | Eligible | Standard calls for generating responses; restrictions apply to Covered Models |
| HIPAA? | Eligible | No details listed |

A common slip is to carry "all models" from the first row into the second. That phrase describes support. The ZDR row has its own condition, so a model can be fully supported by the Messages API while the Covered Models restrictions on ZDR still apply to it.